**Writing up an internal overview of Claude features. For Agent Skills, what should I put under "data retention"? And is it only the uploaded files that get kept?**

Put "standard retention, not covered by ZDR." Agent Skills, the modular packages of instructions, metadata, and optional resources that extend Claude, fall outside zero data retention (ZDR) arrangements. The uploaded files aren't the only thing retained. Two categories are kept according to Anthropic's standard data retention policy: Skill definitions and Skill execution data. A one-line entry for your overview could read: "Agent Skills: not ZDR-eligible; Skill definitions and execution data are retained under Anthropic's standard data retention policy."